# Worked example: how Warp's triage agent learned the "ready to spec" label

Warp, which makes an AI-powered terminal and agentic development environment on the Claude Platform, triages new GitHub issues with an agent. The agent works from an *inner skill*, a file of domain knowledge that explains what each label means and how to research the codebase. A second, *improver* skill runs on a schedule as the "update triage" agent and revises that file from human feedback. One cycle, as described in an August 26, 2026 article by Michael Segner, went as follows.

**The miss.** The triage agent handled a sample issue well but left off one label, "ready to spec". A Warp maintainer commented on the issue with what he expected and why.

**The diagnosis.** The "update triage" agent picked out the concrete feedback signals in the maintainer comments and proposed the smallest edit that captured them.

**The pull request.** It opened a PR against the inner skill. The edit applies "ready to spec" when an issue describes a real problem, even though the exact UI or UX shape is not yet defined. Since the whole update was a skill file, it went through the normal code-review workflow, and the PR came with a description of which signals prompted the change and what it altered.

**The merge.** In this loop a human reviews, approves and merges the PR, and the next run of the triage skill inherits the new knowledge. That last human step closes the loop and leaves a person in control of what actually changes.

As of the article's date, Warp ran the same mechanism at scale across its open-source repo, where spec-writing, review and triage agents each carried a self-improvement loop of their own.